**Which Claude Enterprise organizations kept their current experience**

HIPAA, customer-managed encryption keys, and zero data retention for Claude Code each exempted a Claude Enterprise organization from a default that Anthropic changed. An organization with any of these kept its current experience. Among eligible existing Enterprise organizations, the new default reached those whose admins had made no choice to turn the feature on or off. The feature that Anthropic switched on for them was unified Claude, which brings chat and Claude Cowork together.